Moving a skill version lookup between platforms changes the base URL and the authentication, while the suffix `/v1/skills/{skill_id}/versions/{version}` stays the same. Credentials are an `api-key` header on Microsoft Foundry, a gcloud access token on Google Cloud (Anthropic managed), a SigV4 signature on Claude Platform on AWS, and `Authorization: Bearer $ANTHROPIC_API_KEY` on the Claude API at api.anthropic.com. On each of these four, the operation is Get Skill Version.